# Five uploads and the records they leave

File checks are a beta part of Inference hooks, the Claude Enterprise feature that submits content to an organization's AI security server for an allow or deny verdict. The audit trail is the Activity Feed, which records configuration changes, denials, circuit breaker trips and requests that went ahead uninspected for lack of a verdict. Files reuse those record types. Consider five uploads with **Enforce verdicts** on.

1. **The server denies a spreadsheet.** A denial record is written. It notes that a file was involved and contains no other file data. To learn more, the security team uses the record's identifiers to find the matching entry in its own system.
2. **A slide deck gets no verdict and proceeds** while **Mode** is **Allow the request**. The feed records this, again saying only that it concerned a file.
3. **A report gets no verdict and is refused.** Nothing is recorded.
4. **An oversized document is refused for its size.** Nothing is recorded.
5. **A document proceeds because Anthropic can't read whether the organization may use Inference hooks.** Nothing is recorded.

Two of the five uploads are visible in the feed, so counting file records doesn't count refused files.

Uploads 2 and 3 can share a cause. With **Send file content** on, a server that refuses large request bodies answers HTTP `413`, which is a failure. Repeated large uploads can then trip the circuit breaker, the mechanism that stops enforcement after sustained server failures. Prompts are affected along with files: both fail or go uninspected according to **Failure handling**. The preferred fix is a server that accepts the full request size. Otherwise, reduce **Largest file size (MB)** so that file frames stay below the server's limit.